**`memory_store_id` as a filter on Bedrock List Sessions**

`memory_store_id` is an optional string query parameter of the beta List Sessions endpoint for Managed Agents on Amazon Bedrock (`GET /anthropic/v1/sessions`). It returns the sessions whose resources contain a resource of type `memory_store` with the given memory store ID. Memory store IDs have the form `memstore_...`, as in the request below.

```http
GET /anthropic/v1/sessions?memory_store_id=memstore_01Wf3kQ8tZxB2mVr7HcJ4aNd
```